**"Never infer a tolerance from a drawing"**

The intake form contract in Anthropic's claude-for-manufacturing plugin forbids inferring a tolerance from a drawing. Where a drawing is an image with no dimensions in text, what is visible is extracted and the line is marked for human review. A `specs` entry is not permitted without a `source_ref`, which says where the value came from, or without a `reading_basis`, which says how it got onto the form. A valid entry carries both:

```yaml
- { characteristic: "true position, 4x mounting holes", nominal: "0.0005 in", tolerance: "max", reading_basis: printed_callout, source_ref: "4471-B-drawing.pdf:p2, view A, zone C4" }
```